**Basic workspace operations in the Anthropic Python SDK: method names, endpoints, return types?**

Look at `client.beta.organization.workspaces`, which is part of the SDK's beta namespace. `create(**params)` maps to POST /v1/organizations/workspaces. `retrieve(workspace_id)` maps to GET /v1/organizations/workspaces/{workspace_id}, and `update(workspace_id, **params)` maps to POST on that same ID path. Each of those three returns a `BetaWorkspace`.

For the collection, `list(**params)` sends GET /v1/organizations/workspaces. Its return type is `SyncPage[BetaWorkspace]`.

```python
workspaces = client.beta.organization.workspaces.list()
workspace = client.beta.organization.workspaces.retrieve(workspace_id)
```